**Worked example: reviewing a store's sales and settlements with Pine Labs One**

Suppose a merchant who uses the Pine Labs One connector for Claude wants to check on one store and the money settled to the business. The connector's marketplace listing names tools that match each part of the review.

1. **Start with the business and its stores.** The tools `getMerchantOverview` and `getStoreList` fit the first look. For a single store, the matching names are `getStoreDetails` and `getStorePerformance`.
2. **Check the terminals.** Point-of-sale (POS) terminals can be viewed through the connector, and the listed tool for them is `getPosTerminals`.
3. **Look at recent sales.** The transaction tool on the list is `getLastTransactions`. Merchants can view both recent transactions and transaction summaries.
4. **Follow the money.** Settlements are covered by `getSettlementList` and `getSettlementByUtr`, and payouts by `getPayoutSummary`.
5. **Check on support.** If the merchant has a service ticket open, its status is viewable, and the support-related tools include `getTicketStatus` and `getIssueCategories`.

Now suppose the review turns up a sale that the merchant wants to refund. The connector stops short of that step. According to its listing, Pine Labs One does not initiate refunds, and the same limit applies to payments, payouts and transfers of funds. The merchant can view a profile, stores, terminals, transactions, settlements, payouts and ticket status through Claude, but the refund itself cannot be started there.